**Q: I'm new here and already logged in to Claude Code with my work account. Why does it say `You are not signed in to Google Cloud`?**

Your organization uses in-app sign-in to its cloud provider, which takes a second sign-in. Run `/login` in Claude Code. VS Code users run `claude auth login --organization-gateway` in a terminal instead. Until then, Claude Code refuses each prompt, also in `claude -p`.

`You are not signed in to Microsoft Foundry` means the same for Microsoft Foundry. That step also fixes messages that begin with:

- `Your sign-in to Google Cloud has ended`
- `Your sign-in to Microsoft Foundry has ended`
- `The request to renew your sign-in to Google Cloud was refused`
- `The request to renew your sign-in to Microsoft Foundry was refused`